A developer-tools lead has set up many prompt and agent hooks in Claude Code, and her sessions launch several sub-agents that trigger them too. She wants to know how many of these hooks can run at once, and why a hook she gave half a second seems to get longer.

Claude Code 2.1.312 set limits on this. Prompt and agent hooks now run at most 24 at a time per session, and hooks fired by sub-agents count toward that number. On top of those 24, at most 12 more may run if they have waited longer than their event's timeout. The same release set a floor on the hook `timeout` value: anything under 1 second now counts as 1 second, which explains her half-second hook.